Anyone looking for the repository that belongs to the MCP Tool Annotations Interest Group, the Model Context Protocol community group that reviews existing and proposed tool annotations, will find it on GitHub. The charter calls it the experimental repo and notes that implementation work may be explored in it, even though building SDK features is not what the group mainly exists for. The repository's name is `modelcontextprotocol/experimental-ext-tool-annotations`.